`otlpDesktopLogLevel` is a Claude Desktop managed configuration key that took on a second effect in v20.3155.1 (2026-12-24). Every level except `off` began to also let people rate Claude's replies in the Claude tab. Each rating is sent to the organization's collector along with what the person typed. The `otlpContentCapture` key doesn't change this: the typed text goes with the rating whatever that key says.